**Can I sort the Claude cost report by request count?**

Not on the cost endpoint. The two endpoints of the Usage and Cost Analytics API (beta) accept different `order_by` values, and `requests` belongs to usage:

| Endpoint | Default | Other values |
|---|---|---|
| `GET /v1/organizations/analytics/usage` | `total_tokens` | `output_tokens`, `uncached_input_tokens`, `requests`, `time` |
| `GET /v1/organizations/analytics/cost` | `amount` | `list_amount`, `time` |

To rank by how many requests were made, call the usage endpoint with `order_by=requests`. To rank by money, call the cost endpoint, where `amount` is the cost after discounts and `list_amount` is the cost at list prices. The only value that both endpoints share is `time`.